**Q: Multi-step commands in Anthropic's Small Business plugin: what kinds of handoff bugs are documented?**

The plugin's chain-seams guide (`shared/chain-seams.md`) names three shapes of seam defect, meaning errors at the joins between the steps of a chain, and lists them in the order they bite.

1. One number is passed between two skills that measure different universes, such as whole-company revenue given to a skill that can see only online sales.
2. A recurring cadence is reported to the owner as set although nobody actually set it.
3. Times come out wrong by hours because of time zones.

All three show up only when a command runs end to end; none exists inside a single skill.